**New to OpenShell here. Once a sandbox request comes back `policy_denied`, what is the agent meant to look at before asking for any change?**

Two things: a guide file and the current policy. The openshell-policy-advisor skill, which comes from NVIDIA OpenShell's policy advisor guide and is copied into anthropics/claude-quickstarts, has the agent start with these when the user's task still needs the denied request:

1. Read `/etc/openshell/skills/policy_advisor.md`.
2. Inspect `http://policy.local/v1/policy/current`.

Submitting a proposal comes after those steps. As for how the guide reaches that path, the quickstart's README explains that OpenShell's supervisor installs the files at `/etc/openshell/skills/` itself, but under the 0.1.2 docker driver they never arrive, so the sandbox image copies them there instead.